A critical issue written as `[file:line] - [Issue description] - [Recommendation]` tells the reader where the problem is, what it is and what to do about it. Such entries go under a Critical Issues heading, which follows a 2-3 sentence Summary and precedes Major Issues, Minor Issues and Recommendations. That report layout is prescribed by Pattern 1, the system prompt template for analysis agents, in `system-prompt-design.md` from the plugin-dev toolkit in Anthropic's `claude-plugins-official` repository.